**Generating a set of related reports in one automated run**

Production systems often have to create several related documents from the same data. One approach with Claude Skills is to chain formats: analyze the metrics in a spreadsheet first, summarize the insights in slides next, and finish with a formal PDF. The Claude Cookbook's financial Skills notebook of October 15, 2025 describes the approach as production-ready, suited to complex workflows, and optimized in token usage, with an expected 2-3 minutes for its complete example. It calls the pattern the Automated Reporting Pipeline.